**Our C# agent has natural checkpoints between work phases. Is there a call that tells Anthropic's tool runner "shrink the history now"?**

Yes, `CompactBeforeNextTurn()`. This is compaction on demand: you choose the moment, and the tool runner (beta) compacts the conversation before its next turn. Go uses the same spelling as C#. The helper is `compact_before_next_turn()` in Python, `compact_before_next_turn` in Ruby, and `compactBeforeNextTurn()` in TypeScript, Java, and PHP. The call needs a beta header.

Check one conflict first. The runner also supports compaction at a token threshold, which is configured with a `compact_20260112` entry in `context_management`. A runner can't compact on demand while that entry is there. Use one kind of compaction per runner, and leave the entry out for your checkpoint design.